**Custom tools that take a risky step in Claude Managed Agents**

A custom tool that takes a risky step in a Claude Managed Agents session with async tools (tool calls made from scripts) should rely on your data for two things. First, fill your approval records from the approver, not from anything that the agent sends. Second, take the step's values from your own records. A refund tool, for example, should accept only the refund's ID and look up the payee itself. Managed Agents is in beta, with the header `managed-agents-2026-04-01`.